# Certificate trust behind the self-hosted Agent Proxy

The self-hosted Agent Proxy, in public beta, sits between Claude Code's self-hosted runners and the hosts that their sessions call. Two certificate authorities (CAs) are created for it: the interception CA and the serving CA. A runner and every session on it, git included, must trust both. Calls to `api.anthropic.com` are no exception. When a TLS terminator stands in front of the proxy, the CA that signs the terminator's certificate takes the place of the serving CA.

Trust starts in the system CA bundle. Each runner gets `interception-ca.crt` and `serving-ca.crt`, with a single certificate in each file. Programs other than git, Claude Code among them, also need three environment variables:

| Variable | Points to |
| :- | :- |
| `NODE_EXTRA_CA_CERTS` | A file that contains the proxy's CA certificates |
| `SSL_CERT_FILE` | The whole system CA bundle, with the proxy's CAs added |
| `REQUESTS_CA_BUNDLE` | The same whole system bundle |

Git has a separate case. A runner that sets `GIT_SSL_CAINFO` or `http.sslCAInfo` needs the interception CA added to the file named there as well.

Copied certificates are then checked by fingerprint. For each CA that the proxy's CA script made, run this command on the proxy's machine and again in a container started from the runner image, changing the file name for each CA:

```bash
openssl x509 -noout -fingerprint -sha256 -in interception-ca.crt
```

The two SHA-256 values must match. A TLS terminator's CA has a different reference point: compare the runner's copy with the fingerprint that the owner of that CA gives you.